**Mid-conversation changes on Claude Sonnet 5.6**

Mid-conversation changes let a Messages API application adjust a conversation that is already under way. Claude Sonnet 5.6 offers two kinds: adding system messages, and changing tools, the second of which is in beta. Both are new for code migrating from Claude Sonnet 5, Claude Sonnet 4.6, Claude Sonnet 4.5, Claude Sonnet 4 or Claude Haiku 4.5.